Ana is building a small tool server that searches design notes stored in whichever repository is open. At present each colleague has to paste their repository path into the server's configuration by hand, and the paths go stale when someone clones to a new location.

Claude Code already provides that path. The `CLAUDE_PROJECT_DIR` variable, familiar from hooks as the `${CLAUDE_PROJECT_DIR}` placeholder, is not limited to hooks: Claude Code also sets it in the environment of stdio MCP servers and of plugin LSP servers (language servers that come with a plugin). For hooks, it names the directory the session started in.

If Ana's server runs as a stdio MCP server under Claude Code, it can read `CLAUDE_PROJECT_DIR` from its process environment, and the hand-entered path can be dropped.